**`archived.status` and `archived.archived_at` after an archive call (Python SDK)**

`status` and `archived_at` are attributes you can read on the object that `client.beta.sessions.threads.archive` returns in the Python SDK for Claude Managed Agents (beta). The call takes the thread's ID plus `session_id`, and it frees the thread's place under the session's limit of 25 child threads. It is an optional step meant for threads that have completed their work, and it succeeds only when the thread is `idle`.

```python
archived = client.beta.sessions.threads.archive(thread.id, session_id=session.id)
print(archived.status, archived.archived_at)
```